**Using GitLab in a Claude Tag thread that was already running**

A conversation with Claude may have started before an admin connected GitLab. To bring GitLab into such a thread, the user names the service when asking, for example by telling Claude to use GitLab to check a pipeline. Starting a fresh thread needs no such prompt, because new Claude Tag threads automatically pick up the GitLab connector wherever it is on.